Preserved records are specific records that Anthropic can keep in three narrow cases, and on Claude Platform they're encrypted with Anthropic's key even under customer-managed encryption keys (CMEK). Account data for users in the organization is handled the same way, and it includes names, email addresses, and profile pictures. Features that store data under Anthropic's key stay available, and some of them can be turned off in **Settings**.